**Q: What callback URL do I put on the OAuth client for a managed MCP server in Claude Desktop?**

Use the default redirect URI, the address where Claude Desktop receives the sign-in for each MCP server that an administrator manages:

```text
http://127.0.0.1:53280/callback
```

When you bring your own OAuth client, register this URI on that client. When clients register themselves, allow it on your authorization server instead. An identity provider that accepts any loopback port also matches the portless form, `http://127.0.0.1/callback`.

Don't assume this URI covers every sign-in in the app. Gateway single sign-on and bootstrap sign-in each register a loopback redirect URI of their own.